`sessions.update` is the IAM permission checked for every change to a session's resources on Claude Models on Google Cloud (Anthropic managed). These routes add, change and remove a resource, respectively:

```
POST   /v1/sessions/{session_id}/resources
POST   /v1/sessions/{session_id}/resources/{resource_id}
DELETE /v1/sessions/{session_id}/resources/{resource_id}
```

Neither `sessions.create` nor `sessions.delete` plays a part. Each of those authorizes a single route that acts on the session as a whole: `POST /v1/sessions` for the former and `DELETE /v1/sessions/{session_id}` for the latter.